**Services refused entirely by Claude Tag's credential-minting block**

The credential-minting block, turned on by **Block requests that mint new credentials** on a Claude Tag federated Google Cloud identity, refuses every request to a long list of services, whether the service is named in the host or the path. The list includes Security Token Service, IAM, IAM Service Account Credentials, API Keys, Secret Manager, Cloud KMS, Cloud SQL Admin, AlloyDB, Cloud Build, Cloud Tasks, Cloud Scheduler, Workflows, Google Kubernetes Engine, Dataproc, Cloud Shell, and the Google Workspace Admin SDK. This is current behavior and may change.